For numbers that keep changing, such as this quarter's revenue by region, a Claude user should ask for a dashboard or a custom artifact that reads from connected tools, because those stay current. Both Claude Data dashboards and tool-connected artifacts require a paid plan (Pro, Max, Ultra, Team or Enterprise). The kind of artifact that holds figures as they stood when Claude fetched them, and needs another request to bring in newer ones, is a Claude Doc.